Only one layer of Anthropic's sample Claude support chatbot is tied to Python: the screen that customers type into. Everything that talks to the Anthropic SDK is encapsulated in the `ChatBot` class, which you can rewrite in whatever language you use. The Python-only layer is a Streamlit app, with a `main()` function in `app.py` as its entry point:

```python
import streamlit as st
from chatbot import ChatBot
from config import TASK_SPECIFIC_INSTRUCTIONS


def main():
    st.title("Chat with Eva, Acme Insurance Company's Assistant🤖")
    ...


if __name__ == "__main__":
    main()
```

Launch it from a terminal with `streamlit run app.py`.